**Decision guide: placing agent work so that a team can see and steer it, following Asana**

Asana's Chief Product Officer, Arnab Bose, told Anthropic for its September 29, 2026 article that Asana designs for three things: one shared context for humans and agents, a distinct and auditable identity for every agent, and a durable record of what agents can learn "so the team's knowledge compounds instead of evaporating." The checks below apply that design.

**Will other people review the output?** If so, bring the agent in where the team reviews work. Bose's argument is that an AI-fluent person could probably get a great result one-on-one, but reviewers would see neither the prompt nor the exchange and could not get aligned on guidance they dispute. A shared task holds request, pushback and output together.

**Could the work be mistaken for a colleague's?** Make it visibly agent work, so people know an AI agent is doing it.

**Might reviewers want a different result?** Let them coach. Asana's agents post their plan and steps in the task, where reviewers can add instructions or feedback.

**Do several leaders need the same recurring report?** Deliver it to a shared space. Asana's At-Risk Renewal agent builds a global view, cuts it by region, and sends the digest automatically each morning to the Chief Customer Officer, the Chief Revenue Officer and all regional customer success leaders, who can question it and coach it to remember things for the next run.

**Do managers need status and tradeoffs?** Keep the data in one place. In Command by Asana, a product for managing large engineering teams, a manager can ask in chat why a release is off track and get an answer from the cycle data. Asana's MCP server, a connection that lets assistants read that data, allows Bose to ask Claude instead of opening Command.